After setting up a morning report job late on a Friday, Oliver, who looks after tooling at a print shop, wants to confirm from the reply that the job is live and not on hold.

The Create Deployment response in Claude Managed Agents (beta), returned by `POST /v1/deployments`, shows this state. Anthropic's sample response has these values:

```json
"status": "active",
"paused_reason": null,
"archived_at": null,
"async_tools": {"type": "disabled"},
"metadata": {},
"resources": []
```

`"active"` means the deployment can run sessions; the other status is `"paused"`, under which autonomous triggers are suppressed while manual runs stay permitted. Oliver should not rely on `status` alone, because archived deployments also report `active`. The null `archived_at` is what shows that this one is not archived. The empty `resources` array means no GitHub repository, file or memory store is attached, `metadata` is empty, and `async_tools` has type `disabled`.